A community college instructor is looking for a short, hands-on lesson about agents that keep information between conversations, and she wants to know where to find the files and whether she can send fixes back. "Agents that remember — Memory stores and Dreaming" fits: it is Workshop W3 of Code with Claude 2026, one of the Anthropic-run Code with Claude workshops, and it runs 45 minutes. Its materials sit in the `agents-that-remember` folder of the anthropics/cwc-workshops repository on GitHub. She should treat them as sample code. The workshop's README states "Sample code. Not maintained and not accepting contributions," so any correction she makes for her class stays in her own copy, and she should not expect updates to the original.